**Fragments keep tripping me up on nesting. What does the entire JSON body look like for a locked-down Claude Managed Agents agent on `claude-opus-5-6`?**

This body, sent to `POST /v1/agents` with `anthropic-beta: managed-agents-2026-04-01`, defines the agent in full:

```json
{
  "name": "Restricted Agent",
  "model": "claude-opus-5-6",
  "tools": [
    {
      "type": "agent_toolset_20260401",
      "default_config": { "enabled": true, "permission_policy": { "type": "auto" } },
      "configs": [
        { "name": "bash", "enabled": false },
        { "name": "web_fetch", "enabled": false },
        { "name": "web_search", "enabled": false }
      ]
    }
  ]
}
```

`tools` contains one toolset entry. Within it, `default_config` enables the toolset and applies the `auto` permission policy, and `configs` removes `bash` and the two web tools. Since `auto` can pause a call for approval, reply `deny` when nobody is watching, and never approve every paused call.